**Error: `proxy unavailable: the Anthropic API could not be reached`**

`proxy unavailable: the Anthropic API could not be reached` is an error that a session's requests can hit when they go through Claude Code's self-hosted Agent Proxy. Check that the proxy's machine reaches the Anthropic API and that no device removes headers or query parameters. Then run the diagnostic command as the proxy's account and read its `API:` line:

```
claude self-hosted-agent-proxy doctor
```